Usage credit receipts go to Claude Team plan organizations that have enabled usage credits. Each usage credit purchase is charged separately from the subscription and has its own receipt. That includes purchases made automatically by auto-reload and any usage bundles that an owner buys. As a result, an organization on a Team plan purchased directly on the web may get two receipts in the same month, one for seats and one for usage credits.